Every month Fatima, a platform engineer, works down a spreadsheet of colleagues who need an individual Claude limit different from their team's, entering each number by hand. She would like a script to do it, and wonders if the same script could adjust whole teams' limits too.

For the individual limits, Claude Enterprise offers the Spend Limits API, part of the Claude Enterprise Admin API, which is in public beta. It sets per-member overrides, meaning one member's own limit above or below their group's number, programmatically, so a platform team doesn't have to set each by hand.

The team-wide limits are a different matter. Group caps, the per-member limits that every member of a group inherits, stay in the organization settings, so Fatima still changes those there. If her override list keeps growing, that signals those members need a group of their own.